**When Office does not supply the Entra ID sign-in**

Some Office builds never provide the Microsoft Entra ID sign-in because they do not support nested app authentication, and others fail to provide it from time to time. In a third-party platform deployment with no Claude account, Claude for M365 first turns to the identity hash stored in local storage the last time Office provided the sign-in. If Office has provided none since that local storage was created, conversations are keyed to a random device identifier, also kept in local storage, that model, feature-flag, and usage requests or events already carry. This is the per-installation fallback.